**Q: Our transactions are in sequence and I want the sample to cover the whole period evenly. My understanding is that picking every Nth item is the approach for that. Correct?**

Yes. That approach is called systematic selection, and the audit-support skill in Anthropic's finance plugin recommends it for those conditions in SOX control testing: the population is sequential, and the tester wants even coverage across the period. The skill credits the method with two advantages, even coverage across the population and simple execution. It also names one disadvantage: periodic patterns in the population could bias the results. Because items are taken at a fixed interval, a pattern that repeats in the data is the thing to consider before choosing this method.